Polling hourly for add-on and connector data, a ceramics wholesaler's developer worries that his script will bury the useful events in his Claude Enterprise event viewer, and starts writing a filter to hide them.

There is almost nothing to filter. The viewer draws on the Activity Feed, which records who changed what and when. Reads through the Connectors API (in beta for Claude Enterprise, unavailable with HIPAA readiness enabled) record no activity at all. Among the Plugins API's read calls, the feed can record just one: downloading a plugin's files from a member's personal marketplace, which appears as `claude_plugin_archive_accessed`. Listing plugins, versions, shares, installation settings or marketplaces adds nothing.

The flip side is that the feed can't confirm that these reads took place. The script's Compliance Access Key needs `read:compliance_org_data` for the reads, with the Compliance API on.